**Q: How do I tell a subagent in the Python Agent SDK to think harder or answer faster? What are the options?**

Use an effort level. The Python Agent SDK's `EffortLevel` type guides thinking depth and has five values:

| Value | Meaning |
| :- | :- |
| `"low"` | Minimal thinking, fastest responses |
| `"medium"` | Moderate thinking |
| `"high"` | Deep reasoning |
| `"xhigh"` | Extended reasoning |
| `"max"` | Maximum effort |

One value has a fallback: on models that don't support `"xhigh"`, it falls back to `"high"`. For a subagent, set the level in the `effort` field of `AgentDefinition`:

```python
from claude_agent_sdk import AgentDefinition

reviewer = AgentDefinition(
    description="Reviews code changes",
    prompt="You are a code reviewer. Report issues in the diff.",
    effort="xhigh",
)
```